**`serverCert.cronSchedule` and `serverCert.renewBefore`**

`serverCert.cronSchedule` and `serverCert.renewBefore` govern automatic certificate renewal in Anthropic's Helm chart for Claude Platform MCP tunnels (research preview) when programmatic access (Workload Identity Federation) is used. The first sets when a CronJob runs `setup renew-cert`, defaulting to daily at `0 0 * * *` UTC. The second sets how close to expiry the server certificate must be before the job acts, defaulting to 30 days; outside that window the run is a no-op. The CronJob's name is the Helm `fullname` plus `-cert-renew`. Monitoring expiry and confirming that renewal completes remain the operator's responsibility.